**`--permission-mode auto` in claude-code-action workflows**

`--permission-mode auto` is the flag, passed in `claude_args`, that puts a Claude Code Action step into auto permission mode. According to the CLAUDE.md of anthropics/claude-code-action, a tool call that needs permission and that the allowed tools do not cover then runs only if Claude Code's safety review passes it. The file says to use `claude-opus-4-6` or a newer model, because on an older model Claude Code falls back to its default permission mode.